**My dashboard should show each requested connector's outcome, then drill down to the individual asks. One endpoint or two?**

Two, both in the Admin API's Connectors API.

For the top level, call `GET /v1/organizations/connector_requests`. It returns one entry per connector that current members asked for, with who decided and a status of `pending`, `approved` or `denied`. Append `/{directory_connector_id}` to fetch a single entry.

For the drill-down, call `GET /v1/organizations/connector_requests/{directory_connector_id}/requesters`, which returns an entry for each time a current member asked. The placeholder is the request's `directory_connector.id`.

This API is a Claude Enterprise beta, closed to organizations with HIPAA readiness enabled, and needs `anthropic-beta: ce-connectors-2026-09-16` on every call. A Compliance Access Key with `read:compliance_org_data` can read it while the Compliance API is on.